**Some of our Windows users don't see the status line right after they first open Claude Desktop. It's a tiny PowerShell script, so how could it be timing out?**

On Windows, a `.ps1` script can be slow to start for a few minutes after a user first opens Claude Desktop, and that delay can run into the 10-second limit on the status line program. In Claude Desktop on third-party (3P), `main.log` then holds a `sessionStatusLine` entry saying `was stopped after 10 seconds`. A `.cmd` or `.exe` file starts faster than a `.ps1` script, so either is an option if the gap bothers your users. When the line appears after a later turn ends or the app regains focus, you can leave the script as it is.